**Can I keep adjusting a session's spend cap, or do I get one change?**

*We run long Claude Managed Agents sessions and want to top up the budget in steps, sometimes trimming it afterward. Is there a limit on changes?*

You can raise and lower the cap as often as you like with `sessions.update`. The one constraint is that `max_list_cost` must stay above the list cost the session has already consumed. A value at or below that spend is rejected with a 400. This Python call (beta, `anthropic>=0.121.0`) sets the cap to $5.00:

```python
client.beta.sessions.update(
    session.id,
    budget={"type": "limit", "max_list_cost": {"currency": "USD", "amount": "500"}},
    betas=["managed-agents-2026-04-01"],
)
```

Removal works differently. Passing `budget=None` is a one-way door, because a session that has no budget can't gain one. For your top-up pattern, always send a new amount.